**Claude Code without a terminal: the Code tab of the Claude desktop app**

Claude Code can be used through a graphical interface. The Claude desktop app contains it in a tab named **Code**, at the top of the app's sidebar. From that tab a person points Claude at a folder on their computer, asks it to work on the code there, and then reviews the resulting changes personally. No terminal is involved.

The app ships with Claude Code inside it. Someone who only wants the Code tab has no need to install Node.js or the Claude Code command-line interface (CLI). The bundling has a limit, however: a person who also wants to type `claude` in a terminal has to install the CLI as a separate step.

Getting started in the Code tab calls for a subscription, and the plans that qualify are Pro, Max, Ultra, Team, and Enterprise. People who authenticate with an Anthropic Console API key or through a third-party provider are a different case, which the desktop app treats as its own exception to the subscription requirement.

The unit of work in the Code tab is the *session*, meaning a conversation with Claude about your code. A session begins when you type a task in ordinary language into the prompt box. Typical first requests look like these:

- `Add tests for the main function`
- `Find a TODO comment and fix it`
- `Create a CLAUDE.md with instructions for this codebase`

For a first session, a small project that you already know well is the best choice, since it is the fastest way to see what Claude Code can do.